Moving to an earlier page of a Claude Managed Agents (beta) list takes a request that the developer builds, because SDK auto-pagination only follows `next_page` forward. The steps are short: take the `prev_page` cursor out of the response and pass it in the `page` parameter of a new list call. This works only where backward pagination is supported, which currently means the sessions list, `GET /v1/sessions`.

```
GET /v1/sessions?limit=25&page=<prev_page value>
```